Two brothers disagree about their mother's pierogi recipe. Tomasz, a line cook, wants plain text he can follow quickly at the stove. Marek, a librarian, feels that a bare transcript loses the old-fashioned feel of the card she wrote decades ago.

Claude can serve either preference, and the request decides which result comes back. After uploading a photo of the handwritten card to the Claude app, Tomasz asks Claude to create a clean, typed version of the recipe. Marek uploads the same photo and requests a formatted card that preserves the recipe's vintage character while making it readable. Both versions start from Claude reading the handwriting in the image, so neither brother needs to transcribe the card first.